**Q: I'm new to email marketing. What share of my emails should actually arrive, according to the performance-report skill in Anthropic's marketing plugin?**

The skill, found in the knowledge-work-plugins repository, tracks this with two metrics, and both are divided by emails sent. Delivery rate is emails delivered / emails sent, with a benchmark range of 95-99%. The skill reads it as a sign of list health and sender reputation. Bounce rate is bounces / emails sent, and its benchmark is under 2%. That figure speaks to list quality and data hygiene. If you sent 10,000 emails, the benchmarks would mean 9,500 to 9,900 deliveries and fewer than 200 bounces.